Switching models at conversation boundaries is the routing policy for a product that needs earlier reasoning available on every turn. On the Claude API, a model that cannot read another model's thinking blocks has them dropped, so the conversation stays on the Claude model that produced the blocks and a different model is chosen only when a new conversation starts. A product that needs an older model on certain turns makes the opposite trade: those turns run without the newer model's reasoning.